**Q: New admin here. A developer needs to hook up his github.com account for Claude Code cloud sessions, but the option went away with our unified HIPAA configuration. Is it gone for good?**

It can be restored. Applying the unified HIPAA configuration to a Claude Enterprise organization turns off the built-in GitHub integration, which is why he can't connect. Working with an Owner, go to **Organization settings > Connectors**, turn GitHub back on, and accept the notice. Before you do, check your own network policy: GitHub can open an outbound path from cloud sessions, and your Business Associate Agreement (BAA) with Anthropic doesn't cover data that leaves through it. If no developer needs to connect an account, you can skip this step.